**Q: My claude.ai skills work when I start a session on our self-hosted runners, but my scheduled task can't find them. How do I fix that?**

A: The download happens only in some sessions. When a person starts their own session in a Claude Code self-hosted environment (public beta on Team and Enterprise plans), Claude Code downloads the skills enabled for their claude.ai account into that session's config directory. A cloud scheduled task run doesn't get its owner's skills, and a session that sends model requests to Bedrock or Agent Platform doesn't download any. For a skill those sessions need, add it to your runner image. Outside a project thread, you can instead commit it to the repository's `.claude/skills/`.